**Can artifact templates be granted role by role on Claude Enterprise?**

*Is it all or nothing? I want sales starting slide decks and analysts starting dashboards, without handing every template to everyone.*

It isn't all or nothing. Besides the general Artifacts capability, Enterprise custom roles have separate capabilities named Design, Docs, Slides, Data, and Motion, and each grants starting artifacts from that template. Sales would need Slides, and analysts would need Data.

Sheets (beta) covers starting spreadsheets with formulas and formatting that users and Claude edit together. Whiteboards (beta) covers boards where a team and Claude sketch and arrange ideas. Design systems grants creating and editing design systems, and Claude Design [standalone] gives access to standalone Claude Design at claude.ai/design.

A role can't grant a feature that's off at the organization level.